To watch Claude stream a chat turn into a terminal through Apple's Foundation Models framework, optionally with server-side web search enabled for the turn by `--search`, there is a ready-made command-line target. It won't run without a macOS 27 host. Find it in the GitHub repository `anthropics/ClaudeForFoundationModels`, home of the beta Swift package Claude for Foundation Models, at the path `Examples/ClaudeExample`.